Whether a user enforces at US federal or state level or outside the US, and whether through watch services or only reactively when something crosses their desk, is one of three things asked during setup. A second is where patents are granted: the US, the EPO, PCT national phase countries, or particular places like Germany, Japan or China. The third covers marks held through the USPTO, EUIPO or UKIPO, in Madrid member states, by national filings elsewhere, or at common law only. These prompts make up "Jurisdiction footprint," Part 2 of the cold-start interview in the ip-legal plugin of anthropics/claude-for-legal.